**Q: I already quit Claude Code. From my shell, can I start a copy of my last conversation without adding to the original?**

Yes. Add `--fork-session` to either `--continue` or `--resume`. To branch from the most recent session in the current directory:

```bash
claude --continue --fork-session
```

For a different session, pair the flag with `--resume`:

```bash
claude --resume <session-id> --fork-session
```

Branching copies the conversation so far and puts you in the copy, leaving the original intact. The fork gets its own session ID and shows up as a separate row in the Claude Code session picker. Because `--fork-session` starts a separate process, any "Allow for this session" permission grants from the original don't come along, and you approve them again in the fork.